**What a beta header signals, illustrated with domain-limited web tools**

A beta header is the means by which Claude Platform opens experimental features and new model capabilities to developers ahead of their arrival in the standard API. Whether an integration needs one depends on the API it calls, and web domain restrictions show this well because the same capability exists in two APIs at two stages.

A web domain restriction limits the sites that Claude's `web_search` or `web_fetch` tool can reach. `allowed_domains` names the only hosts that the tool may reach, and `blocked_domains` names hosts that it may never reach.

In the Messages API, the restriction travels inside the request, as one of those fields on the `web_search` or `web_fetch` tool. Its status is Available, and no beta header is listed as required. It also has the widest reach, being the only API listed for the feature on all five platforms, Available on each:

- Claude API
- Claude Platform on AWS
- Claude Models on Google Cloud (Anthropic managed)
- Claude Models on Google Cloud (Google managed)
- Microsoft Foundry

In Claude Managed Agents, the fields sit on the agent toolset instead. Managed Agents is listed for the first three platforms above, and on each of them its status is Beta. The header it requires is `managed-agents-2026-04-01`.

That value is the single required beta header for web domain restrictions, and it belongs to Managed Agents. A developer who limits `web_fetch` in a Messages API request on Microsoft Foundry therefore has no required header to add for the feature, while a developer who limits it on an agent toolset through the Claude API sends `managed-agents-2026-04-01`.